**Test cases for simulating an unavailable encryption key**

*I'm mocking the Plugins API for unit tests. For the scenario where our Claude Enterprise customer-managed encryption key is unreachable, I've stubbed the two 400 codes and the null fields. Anything missing?*

Add a `503` case. While the customer-managed encryption key is unavailable, any of the affected requests can return `503` in place of their usual outage behavior. A complete set of stubs covers:

- Creates, version creates, archive downloads, and served-version changes: `400` with `cmek_key_disabled` or `cmek_key_network_blocked`, or `503`.
- Deleting a plugin in the library marketplace: possibly `400 cmek_key_disabled`, or `503`.
- Reads and lists: normally success with the five encrypted fields as `null`, or `503`.

A client that recognizes only `400` as a failure will mishandle some responses during a real outage.